**Found and missed: antibody-derived binders compared in the Binder Gauntlet back-test**

Five antibody-derived PD-L1 binders went through the Binder Gauntlet screen, which averages best-of-five-seed ipSAE (interface confidence) from fast ESMFold2, full ESMFold2 and Protenix. Two were recognised and three were not. Fv means the antibody's variable region, built as a single chain in two orientations.

| | Found: avelumab Fv, BMS-936559 Fv | Missed: atezolizumab Fv, durvalumab Fv, KN035 |
|---|---|---|
| Binder pLDDT (chain confidence), fast ESMFold2 | 0.89–0.91 | Fvs 0.86–0.89; KN035 0.77–0.79 |
| Interface | mean ipSAE 0.83 and 0.82 (avelumab), 0.64 and 0.68 (BMS-936559) | ipSAE never above 0.28; best-seed ipTM 0.19–0.69 |

The similar chain confidence of the two Fv groups is why the back-tests say the failures look like docking misses rather than folding misses. That average is dominated by framework β-sheet, however, and is silent about the loops. KN035 also dropped to 0.50–0.64 on Protenix.

Construction does not separate the Fvs, since avelumab and BMS-936559 were built like the missed ones from entries of the same period, and nothing at sequence level in the test explains the split. The authors describe a patchy blind spot for antibody-loop interfaces, a finding about the screen rather than about the antibodies.

The successes are less secure than they look. Avelumab's Protenix value rested on one or two seeds, and BMS-936559's heavy–linker–light construct on none (best 0.46). Natural PD-1's rested on one. All three programs placed the de novo binder DBL2_02 and the engineered PD-1 on all five seeds.

Score does not measure potency either. Marketed avelumab scored 0.83 and BMS-936559, which did not go beyond early-phase trials, 0.64–0.68, but the values are predictor confidence and do not track affinity: engineered PD-1, reported to bind thousands of times tighter than natural PD-1, scored 0.84 against 0.83.